**Q: Is it right that League's slide decks now come out of Claude Design and that non-engineers there are coding?**

Both points match what Signy Roland, League's AVP of AI Transformation, told Anthropic. Roland said that everyone's roles at the healthcare software company are blurring. Infrastructure teams such as compliance, legal and finance are now coding, and so is League's COO.

On presentations, getting ready for an all-hands used to mean setting aside hours or days just to make slides. Content for League's weekly town hall and company conference now comes out of Claude Design, with League's own design system and branding built in. As a result, Roland said, staff are no longer spending hours polishing decks.